Counsel for a chain of physical therapy clinics has marked up several clauses in the standard contract, and the team building the clinics' exercise-plan assistant can't send patient details to Claude until terms are settled. Accepting the stock agreement in the Claude Console won't capture those changes.

HIPAA-ready access to the Claude API has a second setup path for this case. An organization that requires a negotiated or custom Business Associate Agreement (BAA) contacts the Anthropic sales team at https://claude.com/contact-sales. Anthropic then executes the BAA and enables HIPAA readiness for the organization.

Two limits apply. HIPAA readiness is enforced at the organization level, so general-purpose API work belongs in a separate organization. Neither path is open to an organization for which Anthropic has a record that it doesn't process protected health information (PHI).